Marco builds review tooling as a Claude Code mod. His mod spawns a helper agent to check test coverage and later sends it a follow-up question, which resumes it. Midway, the person at the keyboard presses Esc. The helper finishes a minute later, yet no result shows in the conversation, and Marco suspects it was lost.

It wasn't. The helper is a subagent, and the follow-up went through `$.session.send`, the mods API call for messaging sessions and agents. In Claude Code v2.1.304 or later, if a subagent that a mod spawned and later resumed with `$.session.send` finishes after the user interrupts a turn but before the user's next input, its finish notice waits. Once the user provides input, such as a message at the prompt, the notice reaches the conversation.

Marco's mod needs no handling for this case and has nothing to resend.